The `mcp-tunnel` namespace holds the two Secrets that a manual install of Anthropic's MCP tunnel Helm chart (Claude Platform research preview) reads: one with the tunnel token from the Claude Console, one with the server certificate and its key. The first command below creates the namespace and does nothing if it is already present, so running it first is safe.

```bash
kubectl create namespace mcp-tunnel --dry-run=client -o yaml | kubectl apply -f -
kubectl -n mcp-tunnel create secret generic mcp-tunnel-token \
  --from-literal=tunnel-token='eyJ...'
kubectl -n mcp-tunnel create secret generic mcp-tunnel-cert \
  --from-file=tls.crt=data/tls.crt \
  --from-file=tls.key=data/tls.key
```